**Delivery attempts in organization webhooks**

A delivery attempt is one try by Anthropic to send an event to your organization webhook endpoint (Claude API, beta). It succeeds only when the endpoint answers with any `2xx` status within 5 seconds; other responses and silence count as failures. Respond first and run slow work later. After a failure, Anthropic tries again a few times over the next few minutes. When none of the attempts succeeds, the event is dropped, so a short outage is enough to lose events.